To help a legal team get started quickly with Claude, Anthropic presents interactive tools that are each built for one specific task, such as a citation check or playbook review. The sequence for using one begins with the built-in example, after which the user can add their own documents and share the tool with colleagues. These tools are called ready-made legal artifacts, and they are covered in the on-demand webinar "How legal teams can get started with Claude."